A logistics company runs a dispatch assistant on Claude Fable 5.1 around the clock. The team wants to learn whether their code rewrites earlier turns in live traffic, but they cannot accept any change in what the model sees during real shifts.

Claude Fable 5.1 has preserved thinking, which checks that the conversation before each replayed `thinking` block is unchanged. The zero-risk way to find such edits in production is to send the beta header alone and leave the `thinking.block_binding` field out:

```http
anthropic-beta: thinking-binding-controls-2026-08-01
```

The header by itself does not turn enforcement on and does not change what the model receives. On a request that gets no error, the Claude API records the check and lists each block that failed as a `thinking_mismatch_allowed` entry in the response's `input_transformations` array. The team can log those entries and trace them back to the code responsible.